Three GitHub CLI commands, `gh pr comment`, `gh pr diff` and `gh pr view`, make up the allowed tools list for the pull request review command in anthropics/claude-code-action. Every one is written as a Bash entry that ends in `:*`, under the frontmatter key `allowed-tools`:

```
---
allowed-tools: Bash(gh pr comment:*),Bash(gh pr diff:*),Bash(gh pr view:*)
description: Review a pull request
---
```

The command carrying this frontmatter is `review-pr`, stored at `.claude/commands/review-pr.md`.